**Tradeoff criteria**

A tradeoff criterion expresses a balance between two goods, as in "shorter is better, but not at the cost of completeness". In an eval for a Claude-powered app, it is best graded with a continuous measure, a value on a range that the eval reports, in preference to a hard pass/fail cutoff. The choice keeps options open, since a threshold can always be laid over a continuous score later. A binary grade throws away the shape of the tradeoff.